**I liked the recap Claude made for me a few months back, but the Reflect page shows something newer now. Is there anywhere I can still read the older one?**

Look in your data export. Claude's monthly recaps of earlier months can be found there, including saved recaps that the Reflect page no longer shows. You can export your data on the web or in Claude Desktop. The export leaves out recaps that you deleted and other recaps the app hides, for example because a newer recap for the same months replaced them or a chat, session or task they used was deleted. In some cases, a recap of a deleted chat, session or task stays stored longer and may appear in the export until it's removed.